ZDR eligibility does not extend to multiagent orchestration in Claude Managed Agents (beta), the feature through which one agent coordinates others inside a session. A single exception exists: self-hosted Managed Agents under Legacy ZDR. Sessions are stateful resources, and their transcripts persist until you delete them.